Security posture data in the Compliance API is available under three conditions. The organization is on Claude Enterprise, Security posture is available to that organization, and its parent organization has the Compliance API enabled. With those in place, the Activity Feed records attestation activities for the organization and the Security posture endpoint returns its control results. Reading either one also requires a Compliance Access Key with the matching scope. The endpoint still answers 404 if the page has been turned off, and for some organizations even when it has not.